Autonomous external red-teaming, in which an AI offensive agent probes an organization's perimeter from outside without credentials or source access, can catch problems that source scanning doesn't see, according to Anthropic's post "Preparing your security program for AI-accelerated offense." The post names four: forgotten hosts, exposed management interfaces, default credentials, and misconfigured storage. Anthropic advises running it on the same cadence as the refresh of the organization's inventory of internet-facing hosts, services and API endpoints.